**Whose token does an outcome evaluation use?**

When an outcome evaluation or an inline agent in Claude Managed Agents calls an MCP server, it borrows the access token of the agent that the session runs. The wider rule is that tokens are issued per agent and per credential. If a triage agent and a reporting agent share a vault, each has its own token, while ten sessions of the triage agent on that credential all use one. This sharing model belongs to `wag` credentials, the beta workload authorization grants feature.